**What an application learns about a cited PDF passage**

For every passage Claude cites from a PDF, an application receives the quoted words, two identifiers for the document, and the pages on which the passage starts and finishes. With Claude on Google Cloud's Vertex AI and the citations feature enabled, these five pieces of information arrive as `cited_text`, `document_index`, `document_title`, `start_page_number` and `end_page_number`.